**Assembling a request without hand-written JSON**

Kofi teaches an evening programming class and wants to show how a Java program describes a question for Claude. His draft lesson glues a JSON body together from strings, and the escaped quotation marks confuse his beginners.

The Anthropic SDK for Java, the library for reaching the Claude API from Java, uses a builder for this. A builder is an object on which values are set one method call at a time before a final call produces the finished object:

```java
MessageCreateParams params = MessageCreateParams.builder()
    .maxTokens(1024L)
    .addUserMessage("Hello, Claude")
    .model(Model.CLAUDE_OPUS_5_6)
    .build();
```

`MessageCreateParams.builder()` starts the chain. The example sets the maximum tokens to `1024L`, adds the user message "Hello, Claude", and selects the model `Model.CLAUDE_OPUS_5_6`. The `.build()` call yields the parameters, which Kofi then sends with `client.messages().create(params)`.